**Design note: what the nodes and edges of a Claude-built knowledge graph hold**

The Claude Cookbook knowledge graph guide (March 23, 2026, Python) keeps its graph in memory with NetworkX. By this stage, entity resolution has produced an alias map from every extracted name to one canonical name, and each relation's two endpoints are translated through that map before loading.

**Graph type.** The container is `nx.MultiDiGraph()`. It is a multigraph because a pair of entities may have more than one predicate, for instance "launched from" and "operated by". It is directed because "Armstrong commanded Apollo 11" and "Apollo 11 commanded Armstrong" are different edges.

**Attributes.**

| Element | Stored values |
|---|---|
| Node | `type`, `description`, `source_docs` (deduplicated documents that mention it), `mentions` (a count) |
| Edge | `predicate`, `source_doc` |

An edge is admitted under the condition `if src and tgt and src != tgt`, where `src` and `tgt` are the canonical endpoints. A relation with an unresolved endpoint is skipped, as is one whose endpoints became the same node.

**Display.** The drawing ties node size to degree, the number of edges at a node, so that hubs holding the corpus together are prominent. Color shows entity type. A picture dominated by one color signals a narrow corpus, and a good mix shows that extraction is finding people, places and things.

**Known limit and remedy.** A node's `description` is the single line from whichever document mentioned it first. For hubs that appear in many documents, entity summarization gathers all mentions, supplies the graph neighborhood as context, and has `claude-sonnet-5-5` write a full profile. Those profiles serve as node content for search results or downstream question answering.